**Blocking a number for all Zoom Phone extensions**

Marking a phone number as blocked for all extensions in Zoom Phone is done with a PATCH whose operation ID is `MarkPhoneNumberAsBlockedForAllExtensions`:

```
PATCH /phone/inbound_blocked/extension_rules/statistics/blocked_for_all
```

One level up, an account's inbound blocked statistics can be listed with GET (`ListAccountLevelInboundBlockedStatistics`) or deleted with DELETE (`DeleteAccountLevelInboundBlockedStatistics`). The Zoom plugin's Phone API reference in anthropics/knowledge-work-plugins lists those two calls, in its Inbound Blocked List tag, on `/phone/inbound_blocked/extension_rules/statistics`.